**Q: Cost report says half my changes need an eval. I don't have one. What builds it?**

Use `/claude-api build-eval`. The `/claude-api cost-optimize` workflow for the Claude API includes only a minimal eval recipe in its validation step, and `/claude-api build-eval` produces a fuller eval than that. It is the command a cost report names under next steps when an eval is the prerequisite.

The eval matters most for tradeoff levers such as effort, budgets and model choice, which exchange cost for intelligence and stay as proposals while they lack one. With an eval in place, the report's shortlist can be measured against it, so you see cost per task and whether the pass rate held.